# Worked Example: Single-Cell Analysis with the Bio-Research Plugin

A researcher has single-cell RNA sequencing (scRNA-seq) results from several batches, saved as `.h5ad` files, and wants one integrated dataset with annotated cell types. She works in Claude Code, where she has installed Anthropic's Bio-Research plugin from the anthropics/knowledge-work-plugins repository. The plugin is also usable with Claude Cowork. It is meant for life science researchers like her, connecting Claude to preclinical tools and databases (literature search, genomics analysis, target prioritization) so that early-stage R&D moves faster.

**Stage one: quality control.** The plugin's single-cell analysis workflow puts QC first, so she starts with the Single-Cell RNA QC skill. This skill automates quality control for scRNA-seq data and follows scverse best practices. Her `.h5ad` files are supported, as `.h5` files would be. The skill applies MAD-based filtering and produces comprehensive visualizations.

**Stage two: modelling.** With QC finished, she moves to the scvi-tools skill, a deep learning toolkit for single-cell omics. It covers eight models: scVI, scANVI, totalVI, PeakVI, MultiVI, DestVI, veloVI and sysVI. Together they serve integration, batch correction, label transfer and multi-modal analysis. Her goal matches the three tasks that the workflow assigns to this stage, namely integration, batch correction and cell type annotation.

**A different starting point.** A colleague who wants to reanalyze public sequencing data would follow the plugin's sequencing pipeline workflow instead. That route downloads data from GEO/SRA, runs an nf-core pipeline for RNA-seq, variant calling or ATAC-seq, and then verifies the outputs.